**Does the last validation run of a cost search on a Claude app get its own pass criteria, or the ones I used along the way?**

The same ones. The final joint confirm, Step 5 of the eval-driven cost-reduction search order, tests the full model, prompt and effort configuration together and reports against the three gates used for individual changes: quality band, cost margin and mechanism. Register them before it fires, re-sample effort around the chosen point at n>=3, and use held-out cases if any exist. The number this run produces is the headline result of the whole search, in place of the scores that picked winners in earlier rounds.